**Worked example: Zingage's judgment call after a patient's fall**

Zingage builds AI agents on Claude for home care agencies. One scenario in Anthropic's case study on the company shows an agent reasoning through an ambiguous situation.

*The event.* A patient fell at home on a Saturday evening. Emergency medical services (EMS) responded and cleared her, and she refused hospital transport.

*First step.* Zingage escalated to the on-call administrator, who did not respond.

*The decision.* Zingage weighed a fall that had required EMS and an elderly patient home alone, and concluded that the patient's son should be notified.

*Follow-through.* It coordinated a wellness check, updated the family, and documented every step. The episode took fifty-six minutes with no human administrator involvement.

Decisions like this carry weight because Zingage handles protected health information, operates under HIPAA requirements, and takes irreversible actions in production systems: updating medical records, committing caregivers to shifts, and flagging potential abuse incidents. "We're not integrating a chatbot," CEO Victor Hunt said. "We're deploying agents that take consequential action in production systems."

Zingage evaluated Claude Sonnet 4.5 and Claude Opus 4.5, and the case study credits Claude's contextual reasoning, without singling out either version, for agents that weigh genuine tradeoffs instead of pattern-matching to the most common response. Its illustration is the choice between contacting a dementia patient's family and silently restaffing.

Hunt also pointed to the people involved. Caregivers who call out are often stressed, embarrassed, or dealing with a genuine emergency, and clients' family members are scared. In his words, "The AI has to meet people where they are emotionally, not just process a transaction."